**Who makes the commit-commands plugin for Claude Code, and what version is it on?**

Anthropic is the listed author, and the plugin's README gives its version as 1.0.1. The Commit Commands Plugin lives in the `plugins/commit-commands` folder of the anthropics/claude-plugins-official repository on GitHub. It provides three slash commands for git work. `/commit` creates a commit with an automatically drafted message, `/commit-push-pr` commits, pushes and opens a pull request in one step, and `/clean_gone` removes local branches that have been deleted from the remote. The README's Author entry reads "Anthropic (support@anthropic.com)".